In her second week as a support agent, Hannah has to reply to a sensitive complaint. She is unsure what to confirm first and whether her manager should see the message before it goes out.

The /draft-response skill in Anthropic's customer-support plugin (anthropics/knowledge-work-plugins) ends its output template with a block meant for the sender only:

```
### Notes for You (internal — do not send)
- **Why this approach:** [Rationale for tone and content choices]
- **Things to verify:** [Any facts or commitments to confirm before sending]
- **Risk factors:** [Anything sensitive about this response]
- **Follow-up needed:** [Actions to take after sending]
- **Escalation note:** [If this should be reviewed by someone else first]
```

"Things to verify" answers Hannah's first question and "Escalation note" answers her second. Because the block is marked internal, she leaves it out when she copies the reply to the customer.